Adding an app to a Zoom meeting and deleting it again are the two in-meeting app endpoints covered by the granular OAuth scopes reference of the Zoom plugin for Claude. Neither endpoint has a `:master` scope listed. Both use the resource name `open_app`, with the action `write` for adding and `delete` for deleting:

```
meeting:write:open_app
meeting:write:open_app:admin
meeting:delete:open_app
meeting:delete:open_app:admin
```